Sun-woo sees her Claude Code runner exit the moment its last session ends, although the same owner often queues another a few seconds later. She wonders whether it can linger briefly.

On the Claude Code self-hosted runner (public beta, Team and Enterprise plans), `--drain-grace-sec <n>` decides when the runner exits after its active sessions finish. The default `0` exits immediately without polling for more. With `--drain-grace-sec 60`, or `SELF_HOSTED_RUNNER_DRAIN_GRACE_MS=60000`, the runner stays alive and re-polls the locked owner's queue for 60 seconds first. The cost is that she gives up per-session container isolation.

The setting applies only until the runner receives a shutdown signal or reaches its retire time. After a first signal deferred with `--defer-shutdown-max-min`, which keeps attached sessions running, the runner exits as soon as it holds no sessions, whatever the grace value.